**We're about to add Toffu to Claude, and my manager asked what keeps it from editing our ads on day one. What do we have to switch on, and does anything cap spending afterward?**

Toffu starts with all writes turned off. According to the plugin's Claude marketplace listing, they stay off until a workspace owner or admin turns on MCP write access, and that setting is turned on in Toffu. Once write access is on, server-side budget limits apply to every apply, meaning each call to apply_change or apply_write that runs a stored proposal. The confirmation process also remains: a propose_* tool stores the change and returns a preview, and the client makes the apply call after showing the user that preview.